**Sprint backlog: adopting Claude Sonnet 5.6 in an invoice-extraction service**

The service calls Claude Sonnet 5.5 on the Claude API through an outbound proxy and uses structured outputs. The tickets are ordered by when each is due.

**NET-1, now: upgrade the proxy.** It negotiates TLS 1.2 without P-384. On December 18, 2026, Anthropic announced P-384 keys for the TLS certificates of the Claude API, Claude Console, and claude.ai. Enabling either TLS 1.3 or P-384 addresses it. We choose TLS 1.3, because Anthropic recommended it and said that the Claude API will require it in the future.

**NET-2, now: look for certificate pins.** Most clients needed no changes, but anyone who pins Anthropic's certificates was told to check the pins.

**APP-1, before the switch: handle a new stop reason.** `schema_enforcement_failed`, announced on December 21, 2026, means that the output didn't match the schema. It occurs in rare cases with structured outputs or strict tool calls on models later than Claude 5.5. Add a branch for it and update the SDK.

**APP-2, before the switch: complete the Claude Sonnet 5.6 migration checklist.** Search for code that turns thinking off or edits a conversation's system prompt, tools, or earlier messages, since either can break on Claude Sonnet 5.6. The reviewer screen shows thinking summaries live and needs another progress indicator, because Claude Sonnet 5.6 sends them after the reasoning ends.

**OPS-1, no deadline: record hosting options.** At their December 21, 2026 launch, Claude Sonnet 5.6 and Claude Opus 5.6 were available on the Claude API, Amazon Bedrock (`bedrock-runtime`), Claude Platform on AWS, Claude in Microsoft Foundry, and Claude Models on Google Cloud (Anthropic managed and Google managed).